A developer has shipped the first version of an AI assistant and is planning the second. He is weighing whether to split the work among several components and how closely to tune his instructions to one model.

n8n's AI Workflow Builder, which creates automations from chat descriptions using Claude, shows one path. According to the Claude customer case study on n8n, the architecture evolved after launch into a multi-agent system, in which specialized agents manage different parts of the workflow creation process. The team's prompts became heavily tailored to Claude Sonnet 4.5.

n8n also tried a code-based approach, where Claude generates code rather than making tool calls. These were early experiments, and the case study said they had shown promising results with more capable models.